**The Canva plugin for Claude: an overview**

The Canva plugin, listed in the Claude plugin marketplace, links Claude to Canva's MCP server. Through that link a user can create, edit, review, resize and brand-check Canva designs in natural conversation. Connecting to the Canva MCP server is a requirement for using the plugin.

Six specialized skills make up the plugin:

1. **Edit** changes existing designs.
2. **Resize** adapts a design for social platforms.
3. **Bulk-create** produces designs from spreadsheet data.
4. **Brand-check** runs brand-kit compliance checks.
5. **Design feedback** gives structured comments on a design.
6. **Comment implementation** automatically carries out feedback left in comments on a design.

The edit skill works through a safe transaction-based protocol. According to the plugin's listing, every edit passes through a preview-and-approve flow before it is committed, which keeps the user in control of what changes in the design.

After installation, a user states the task in plain language. The listing offers example prompts such as "Edit the headline text in my Canva design" and "Check this Canva design against my brand kit". The first asks for a change to an existing design, which is the work of the edit skill, and the second asks for a compliance check against the user's brand kit.